**Connection rule for ranked permission policies (Enterprise Admin Console)**

The connection is how Claude Desktop 3P reaches your inference provider. In the Enterprise Admin Console, a user with several per-group permission policies gets the connection of the highest-ranked policy that sets **Inference provider** or any other connection setting, such as a request header. Suppose the first policy only adds one request header and the second has its own connection. A user in both groups gets the organization-wide connection with that header, and none of the second policy's connection or model settings.